**Q: After a prospect intake my folder has originals and redrafts side by side. I assume the redrafts are the ones meant for the prospect?**

That's correct. Once the compliance step has run, the prospect-intake skill in Anthropic's Claude for Financial Advisors plugin treats the Prospect Summary and the What-to-Expect Memo as meaning their redrafts: `prospect-summary-compliance-redraft.md` and `what-to-expect-compliance-redraft.md`. Whenever Claude hands the documents back, lists them for attaching or offers to send them, it is told to name those redrafts and never the original drafts.

Claude is also told to say which file goes to the prospect any time it shows you a file list. The skill explains why: an undifferentiated list with the original and the redraft next to each other is how the pre-compliance draft gets sent by mistake.